A technical writer has scrolled back to compare two drafts Claude produced earlier. She wants to know whether Claude has said anything since, and she doesn't want to give up her place just to check.

In Claude Code's fullscreen rendering, a research-preview display mode turned on with `/tui fullscreen`, scrolling up pauses auto-follow, the behavior that keeps the newest output in view. During that time a `Jump to bottom` button floats over the bottom edge of the transcript. When new output arrives, the button shows a count such as `3 new messages`, so she can see that something is waiting.

To resume following she has three routes: click the button, press `Ctrl+End`, or scroll to the bottom. On a Mac keyboard `Ctrl+End` doesn't reach Claude Code, so there she clicks or scrolls.